MCP interceptors, the planned Model Context Protocol primitive for validating and transforming context operations, are meant to be discoverable and invocable through MCP's existing JSON-RPC patterns. The Interceptors Working Group charter of 2026-04-21 sets this goal across deployment models that include in-process, sidecar, and remote service. This was a plan as of that charter, when the proposal SEP-1763 was still in Draft status.